**What does "reliable knowledge cutoff" mean for a Claude model? Claude Sonnet 5.5 lists two cutoffs and I can't tell them apart.**

The reliable knowledge cutoff is the date through which a model's knowledge is most extensive and reliable. It is listed separately from the training data cutoff, but for Claude Sonnet 5.5 the two have the same value: June 2026.

Don't confuse either one with the release date. Claude Sonnet 5.5 was released on September 28, 2026, a few months after its cutoff. For comparison, Claude Fable 5.2 and Claude Haiku 5.5 also have a June 2026 reliable knowledge cutoff, while Claude Sonnet 5.6 and Claude Opus 5.6 reach October 2026.